**A conversation after revoking an MCP tunnel's setup token**

Two engineers had just finished certificate setup for a Claude Enterprise MCP tunnel, using the **Setup token** option.

"The Owner revoked the token under **Setup tokens**," the newer one said. "Are we finished with it?"

"Not yet. While it was valid, whoever held it could add or revoke a certificate authority on the tunnel. Revoking the token doesn't take away a CA that it added. So we print the CA fingerprint of every install, and the Owner compares them with **Certificates** on the tunnel's page. We do that once for each setup token."

"Every running install?"

"Stopped ones too, and installs that share a cluster or host. For Helm, use each install's own name and cluster context. For Docker Compose, work from each install's own deployment directory."

"We added a second host to the Compose install. And there's the forward proxy."

"An added host uses its first host's CA. The forward proxy's CA isn't expected in this comparison."

"Suppose the page lists a CA and nobody knows where it came from."

"Then we follow the procedure for revoking an unused certificate, together with an Owner. Its first job is to rule out an old CA that an install still serves."

"And if it's still a mystery, the Owner revokes it and we move on?"

"We also go through the response for a compromised MCP tunnel, even when the Owner has revoked that CA."

"Our other tunnel uses our own certificates. Same audit?"

"That depends on its history. If no setup token was ever created for it, these steps are skipped."